Entries in `mcpServers`, under `networkPolicy.egress` in the Helm chart for a Claude Enterprise MCP tunnel, identify a server either by labels, namespace, and port or by CIDR and port. They apply when you use the chart's egress policy. The first entry ends the default rule that allows pods in the release's namespace, so list every MCP server, the ones in that namespace included.

```yaml
networkPolicy:
  egress:
    enabled: true
    mcpServers:
      - {labels: {app: docs-mcp}, namespace: docs, port: 8080}
      - {cidr: 10.0.12.7/32, port: 9000}
```